**Scoring answers that need judgment**

Grace manages a support team and maintains a Claude Code plugin that drafts refund replies. She has been reading each test reply herself to decide whether it is acceptable, because no simple text match captures that.

An `llm` grader in `claude plugin eval` (Claude Code v2.1.269 or later) hands this decision to a judge model. Each file under a case's `graders/` directory is one check, applied after the run. Grace sets `type: llm` in the frontmatter of `graders/criteria.md` and writes the rubric in the body as concrete PASS and FAIL conditions:

```markdown
---
type: llm
---

PASS if the reply states the refund amount and apologizes for the delay.
FAIL if the amount is missing or the reply blames the customer.
```

The verdict can vary between runs, more so on long text, and judge calls count against her plan's usage or API bill.